**Does paying for extra usage move the reset clock?**

Amara runs a small bakery and uses Claude Pro for supplier emails and menu costing. On a busy morning she went past her session limit and kept working on a pay-as-you-go basis. Now she wonders whether that pushed back the time her included usage returns.

It didn't. She was running on usage credits, which let Pro, Max, and Ultra subscribers continue at standard API rates after fully using a plan limit. While usage credits are in use, the plan's schedule stays the same: any session limit resets every five hours, and weekly limits reset once a week, as usual.

Since the five-hour windows keep their normal rhythm, Amara can plan heavy tasks such as a full menu recosting around them and use her plan's included usage first.